**Q: Steps to make a new smart report in Claude Enterprise?**

With smart reports turned on for your organization and a role that can create them:

1. Open Analytics > Smart reports (claude.ai/analytics/insights) and click "New report."
2. Type a name.
3. Select a team or department. This option appears only with at least one RBAC (role-based permissions) group, or SCIM provisioning that sends department or cost center fields.
4. Select a date range and the products to include.
5. Preview how many sessions will be sampled.
6. Click "Add files" to add documents that help Claude tailor the report.
7. Choose who to share it with.
8. Choose a report template, the questions Claude will answer, and any custom insights.
9. Click "Create report."

The date range can cover up to the last 28 days.